An admin screen at a greeting-card company shows Claude's verses appearing a few words at a time. The developer now generates the whole holiday range as a background job and wants staff to watch the text arrive the same way, so each request keeps this setting:

```
stream: true
```

It fails validation. The Message Batches API, which handles large sets of Messages requests asynchronously, does not stream. Batch results come back as a single file, and a batched request containing `stream: true` returns a validation error.

The fix is to drop the setting from every request in the batch and redesign the screen around status. The app polls the batch and loads the verses once all messages have completed or 24 hours have passed, whichever comes first. Word-by-word display remains a matter for the live tool's regular Messages API calls.